**I start lots of sessions from agent view in Claude Code. Can I set the effort level there for new ones? And does anything warn me about heavy usage?**

Both arrived in Claude Code 2.1.299 (October 14, 2026). That release added the `/effort` and `/fast` commands in agent view, where they set what new sessions start with. Typing a bare `/model`, `/effort` or `/fast` in agent view, meaning the command with nothing after it, opens a picker.

For your second question, run `/usage`. Version 2.1.299 added warnings to it for four things: max effort, workflows, always-on context and large tool results.